Luis is on call for a ticketing website. A deployment sits waiting for someone's go-ahead, another run failed and needs a second try, and he wants to know whether an AI agent has anything to work with in either case.

His team uses CloudBees Unify, a DevSecOps platform, and the CloudBees Unify MCP Server on the Claude marketplace lets an agent run and troubleshoot its workflows. The listed automation tools include:

```
automation_approve_manual_gate
automation_reject_manual_gate
automation_jobs_list
automation_pending_tasks_list
automation_rerun
automation_stop
automation_trigger_by_branch
```

A manual gate is a point that waits for a decision, and the pair `automation_approve_manual_gate` and `automation_reject_manual_gate` is named for the two outcomes. For the failed run, `automation_rerun` is the name to look at. The other names refer to listing jobs, listing pending tasks, stopping, and triggering by branch.